The summary block from Claude's on-demand compaction (beta header `compact-2026-09-04`) has to go back to the API untouched. Extra fields break it: in Python, a plain `model_dump()` adds `citations: null` and `text: null`, and the API rejects such a block with a 400 like `messages.0.content.0.compaction.citations: Extra inputs are not permitted`. If you serialize blocks yourself, use `to_dict()` or `model_dump(exclude_none=True)`. Edits break it as well: altering the block's `content` or `signature` yields a 400 with code `compaction_content_mismatch` or `compaction_signature_invalid`.